The 10x Genomics extension for Claude takes conversational requests and translates them into actions on the 10x Cloud Analysis platform. It streamlines workflows for three kinds of analysis: gene expression, cell multiplexing, and CRISPR screening. The extension is installed in the Claude Desktop App, and the user authenticates with a 10x Cloud Analysis account as part of that installation.